**400 "cursor does not match current query parameters" on spend limits**

*Our Claude Enterprise admin tool lets people change a filter while paging, and this error appears right after.*

Pagination cursors in the Claude Enterprise Spend Limits API are bound to the filters that issued them. A `next_page` cursor, which you send back as `page`, belongs to one sequence of requests. Changing `user_ids[]`, `period[]`, `status[]`, or `actor_ids[]` while passing an old cursor returns a 400 with "cursor does not match current query parameters".

Have your tool discard the stored cursor whenever a filter changes and begin a new sequence from the first page. While continuing an existing sequence, keep the query parameters the same from one request to the next.